A long PDF may fail to open in Claude Code with the error `pdftoppm is not installed`. It can appear when the Read tool reads a page range, which Claude does for PDFs longer than 10 pages. On Debian or Ubuntu, run `apt-get install poppler-utils`. On macOS, run `brew install poppler`. Windows and every other platform need a poppler build that makes `pdftoppm` available on the `PATH`. In each case the missing piece is poppler-utils.